The Pathway Decision, Step 2A.2 of the device workflow in the Clinical Trial Protocol skill from Anthropic's anthropics/healthcare repository, routes a device by its FDA class. A Class III (high-risk) device goes to the PMA Research Track, Step 2A.3a. A Class II (moderate-risk) device goes to the 510(k) Research Track, Step 2A.3b. If that search finds no predicate devices, Claude is told to consider the De Novo Track, Step 2A.3c.